Claude for Android handles chat search differently before and after version 1.261123. Earlier versions send the typed terms in the request URL, which means the terms might be recorded in logs outside the customer-managed encryption key (CMEK) of a Claude Enterprise organization. Once the app is updated to 1.261123 or later, chat search terms stay out of the URL.